**Q: Brightcove MCP server has dedicated tools for live and SSAI analytics, correct?**

A: Correct. The Brightcove MCP server, which connects Claude to a Brightcove account, has analytics tools whose names start with `analytics_`. Its listing in the Claude marketplace names these among them:

- `analytics_get_summary`
- `analytics_get_realtime_viewers`
- `analytics_get_account_ccu`
- `analytics_get_live_events`
- `analytics_get_live_timeseries`

For SSAI (server-side ad insertion), the listed tools include `analytics_get_ssai_impressions`, `analytics_get_ssai_ad_requests` and `analytics_get_ssai_session_summary`. They belong to the server's broader ability to query video and account analytics from Claude. The listing states that read-only tools run immediately, while tools that change or delete data wait for your confirmation.